**I logged into the Claude Console looking for Workbench and can't find it. Was it removed?**

It was renamed. Anthropic changed the name of Workbench in the Claude Console to Playground, and it announced the change in a claude.com changelog entry for API accounts titled "Workbench is now Playground." The tool to open is Playground. According to that entry, Playground supports every parameter of the Messages API and comes with templates for features like code execution and web search. The same entry also states two limits that applied when it was published: Playground did not save prompt history, and it did not evaluate prompts.